**Adding Claude Enterprise to a record of agent activity**

Investigating a risky action or applying security standards to Claude depends on seeing what Claude agents and chats are doing. One integration gives security teams that view by placing Claude Enterprise conversations and activity logs in a record of agent activity, and the company that keeps this record is Forever. Its data source is the Claude Compliance API from Anthropic, which a Claude Enterprise organization's Primary Owner must enable before an access key is created.